**I've run our Claude Enterprise account for a while. With the December change extending mobile restrictions to browsers, notifications and Duet calls, I assume there's a new toggle and I have to block everyone again?**

No on both counts. Anthropic's changelog entry of Dec 9, 2026 says there's no new setting: the existing mobile access setting for Claude Team and Enterprise plans was extended in place. Anyone your organization had already blocked from the Claude mobile apps became covered for the added surfaces as well, namely claude.ai in phone and tablet browsers, push notifications to the mobile apps, and Claude Duet voice calls. No action is needed from you to apply those existing blocks to the new areas.